**Telling both the model and the application that advice ran out of room**

When an advisor model reaches its cap, the executor model learns of it through a line added to the end of the advice, for example `[Advisor output truncated at max_tokens=2048.]`, where the number matches the configured cap. Application code sees that line as well if the result is the plaintext `advisor_result` variant, and it can check `stop_reason: "max_tokens"` in the result block. Both depend on one setting: `max_tokens` in the definition of the beta advisor tool, `advisor_20260301`. Without it, the Messages API sends neither.